A help-desk software vendor sends traffic from many retail chains to Claude through Amazon Bedrock. An engineer worries that trouble with one chain would look like trouble with the whole vendor, and has been adding customer names to internal logs as a stopgap.

When the vendor offers Enterprise Frontier Safeguards (EFS), which keeps retained prompts and responses in customer-controlled storage, the separation is part of the design. The vendor acts as a platform serving its own "end customers." Every end customer on EFS gets a dedicated Bedrock project inside the vendor's AWS account. The vendor links that project to a user profile in its Anthropic organization.

The user profile tells Anthropic which end customer is involved, so Anthropic can isolate an issue with one chain from the rest. Two chains need two projects and two profiles. EFS is on for each project and off for the account.